Error recovery for a Messages API stream on Claude 4.5 models and earlier has three steps:

1. Keep all content received before the error.
2. Send a new request in which a new assistant message begins with that partial response.
3. Stream the remainder.

Claude 4.6 and later models change step 2: the partial response goes in a user message with an instruction to continue. Tool use and thinking blocks cannot be partially recovered, so streaming resumes from the most recent text block. A stream with structured outputs or strict tools is discarded and the request is sent again.